**While debugging auth on my MCP server, can I include the API key in a log message? It's only at debug level.**

No, and the level makes no difference. Model Context Protocol (MCP) log messages MUST NOT contain credentials or secrets, personal identifying information, or internal system details that could aid attacks. An API key falls in the first category, so strip it before sending the `notifications/message` notification. Beyond those prohibitions, implementations SHOULD rate limit messages, validate all data fields, control log access, and monitor for sensitive content. These rules belong to the Logging feature in protocol version `2026-07-28`, which is deprecated as of that version: existing implementations SHOULD migrate to `stderr` for stdio transports or to OpenTelemetry.